Each time a veterinary clinic's appointment assistant needs a tweak, its developer creates a fresh copy with a name like "scheduler-final-3" and repoints the app at it. She fears that editing the original would wipe whatever she didn't resend.

Updating in place is safe on that count. An agent in Claude Managed Agents (beta) is versioned: an update that changes the configuration generates a new version. Omitted fields are preserved, so the request needs only what is changing. This Python SDK call alters the description and leaves the model, system prompt and tools alone:

```python
updated_agent = client.beta.agents.update(
    agent.id,
    version=agent.version,
    description="Books and reschedules pet appointments.",
)
```

One limit matters when she tidies up her old copies. The API rejects updates to archived agents, so the one she intends to keep editing must stay unarchived.